**Someone told me Claude injects a hidden prompt when tools are on. Am I paying for that?**

Yes. Whenever a Claude API request uses `tools`, the API automatically includes a special system prompt that enables tool use. Its tokens are added to your normal input and output tokens when the request's total cost is calculated.

The size depends on two things: the model and your `tool_choice` setting. On Claude Opus 4.8, for instance, it is 290 tokens with `auto` or `none` and 410 tokens with `any` or `tool`, assuming at least one tool is provided. Setting `none` while still sending tools does not remove it. The count falls to 0 additional system prompt tokens when you provide no `tools` and the tool choice is `none`.